Checking Claude Code's searches through `Bash` rules or hooks fits the default on macOS, Linux, and WSL, where Claude runs `find` and `grep` in its shell. That setup needs two additions in one situation: when Claude writes code that can call the Glob file-name tool and the Grep content-search tool directly, which it can do by default in Code Mode. Anyone using Code Mode should add checks covering both tools.